Source data, as the NIH/FDA Phase 2 and 3 clinical trial protocol template defines the term, are "all information, original records of clinical findings, observations, or other activities in a clinical trial necessary for the reconstruction and evaluation of the trial." The template adds that electronic source data are "data initially recorded in electronic form." Both definitions appear in Section 10.1.9.1, Data Collection and Management Responsibilities, of the template that the clinical-trial-protocol skill in Anthropic's anthropics/healthcare repository carries among its assets.